# Decision guide: an untrusted file is already in a running Claude conversation

The situation: a file that others can edit, or stored memory, sits in `system` or in the opening message of a live conversation, and it should have been delivered as a `tool_result`. Simply cutting it out fails the prefix check, which verifies that the conversation before a replayed `thinking` block is unchanged. All earlier thinking becomes invalid; the Claude API has been observed to return a 400 with `prefix_mismatch_behavior` in `"error"` mode. New conversations avoid this by using `tool_result` from the start. A running one has two options.

| | Option A: freeze and append | Option B: move and strip |
|---|---|---|
| Action | Keep the opening message and `system` as last sent; append each new version as a `tool_use` / `tool_result` pair | Move the text; delete all earlier `thinking` and `redacted_thinking` blocks |
| Thinking | Blocks produced since those parts last changed survive | Earlier blocks are gone |
| Old text | Stays where Claude reads it as an instruction | Leaves that position |
| Condition | If those parts changed earlier in the conversation, also send `"drop_block"`, which needs `adaptive` thinking | Done once, between tool rounds, as a recorded strip |

`"drop_block"` is the `prefix_mismatch_behavior` value that drops failing blocks so the request succeeds.

**Is the file-reading tool declared yet?** Adding it to `tools` in the ordinary way is another edit. Append it with `defer_loading: true` and announce it with a `tool_addition` block, under the beta `mid-conversation-tool-changes-2026-07-01`.

**Does `tools` already hold a non-deferred tool?** The deferred route requires one. If none exists, take Option B and add the reader as a regular tool in that same request.

**Does the text hold a secret, injected text or personal data you must delete?** Then it has to be removed; leaving it in place is not a choice.